1Password for Claude, available in beta to paid Claude plans through Claude Desktop on macOS, grants credential use one task at a time. When the user approves a login, the access is scoped to the task Claude is currently doing and ends once that task is complete. As a result, Claude never holds standing access to the user's 1Password vault.